**Q: Claude Code gave me a code for Microsoft's page, and now it wants me to confirm the sign-in. Is it fine to just hit yes?**

Check first. This happens in an Enterprise Admin Console organization whose Entra ID sign-in flow is `device-code` or empty. You enter the code from Claude Code on Microsoft's page in your browser, and Claude Code then asks you to confirm.

Select "Yes, continue" in only two cases: Claude Code shows your own account, or it shows no account and you entered the code yourself. In any other case, select "No, cancel".

If you're signing in with `claude auth login --organization-gateway`, you answer from the keyboard. Type y and press Enter in place of "Yes, continue", or press Enter alone in place of "No, cancel".